A marketing operations lead keeps getting slide decks and spreadsheets from Claude that look different from one another. She wants a worked model for making every generated file follow one house style.

The anthropics/claude-cookbooks GitHub repository has an example of this. It is a custom skill called applying-brand-guidelines, defined in `skills/custom_skills/applying-brand-guidelines/SKILL.md`. Skills are packages of instructions, executable code and resources that Claude can discover and load for a specific task. This one applies consistent corporate branding and styling to generated documents, covering colors, fonts, layouts and messaging.

Its sample brand belongs to a made-up technology solutions company, Acme Corporation, whose tagline is "Innovation Through Excellence". The Acme values are not her company's, but the file shows her how a brand's visual and written rules are written down as instructions for Claude.